An indie studio runs a bug-triage agent for its mobile game on Claude Managed Agents, using Claude Haiku 4.5. The lead developer wants to give the agent a larger allowance for reasoning on difficult crash reports, and he can't find a number to raise.

On Claude 4.5 models, such as Claude Haiku 4.5 and Claude Opus 4.5, Managed Agents uses extended thinking, in which Claude thinks against a token budget. Managed Agents fixes that budget, and a developer can't change it. With direct `messages/create` calls, extended thinking is `type: "enabled"` with a required `budget_tokens`, but an agent has no `thinking` field to hold those values.

His practical option within Managed Agents is a different model. Outside the Claude 4.5 models, Managed Agents uses adaptive thinking, so an agent on Claude Haiku 5.5 has Claude determine whether and how much to think.